**Decision guide for administrators: Claude Code deployment changes of late 2025**

An administrator rolling out Claude Code can match a need to the release that first met it. Running `claude --version` on a machine shows which version it has installed.

**The organization wants enterprise managed settings.** Support for them was added in Claude Code 2.0.68 on December 12, 2025. The release did not describe a self-service switch. It told organizations to contact their Anthropic account team to have the feature enabled.

**The fleet runs Windows and needs a location for managed settings.** Choose `C:\Program Files\ClaudeCode`. As of 2.0.58 (December 3, 2025), managed settings on Windows preferred that directory if it existed. The same release warned that support for `C:\ProgramData\ClaudeCode` would be removed in a future version, which makes the ProgramData path a poor choice for a new rollout.

**Developers use Claude Code through Bedrock and sign in with AWS Management Console credentials.** Version 2.0.64 (December 10, 2025) added Bedrock support for credentials obtained with this command:

```bash
aws login
```

That release also made token counting on Bedrock more efficient.

**Some staff want a desktop application.** Claude Code for Desktop was introduced in 2.0.51 on November 24, 2025, with the download at https://claude.com/download. Opus 4.5 was added in the same version.

**Someone asks whether a Pro plan covered Opus 4.5.** The answer changed with the date. In 2.0.51, Pro users could buy extra usage for access to Opus 4.5 in Claude Code. Version 2.0.58 included the model in the Pro subscription.